**Q: I'd like Claude Code to work on its own overnight inside our dev container. Is there a way to stop it asking for approval, and is my laptop safe?**

Start Claude Code with the flag that turns off permission prompts:

```
claude --dangerously-skip-permissions
```

A dev container suits unattended operation because Claude Code runs there as a non-root user and its commands execute inside the container. Your laptop is not fully sealed off. Claude can still change any file in the bind-mounted workspace, and those edits appear directly on your host. It can also reach whatever the container's network policy allows. With this flag, a malicious project could exfiltrate anything accessible in the container, including the Claude Code credentials in `~/.claude`, so use it only with trusted repositories and monitor Claude's activity.